The thinking display value controls whether longer progress updates from Claude Sonnet 5.6 are visible on the Claude API. A progress update is a note that Claude writes between tool calls, returned as a `thinking` block. Claude Sonnet 5.6 hides the longer ones by default, so any update that exceeds a sentence or two arrives as an empty `thinking` block. Set the display value to show them if you want the text.